Every Friday, Deon opens his team's recipe assistant, types three or four requests, skims what Claude returns and posts "seems good" in the team chat. Nobody can say what "good" means, and nobody has a number to track from one week to the next.

Prompt evaluation replaces this ritual. It is automated testing that produces objective metrics on whether a prompt for Claude is actually effective, so the team measures instead of guessing. Deon would run the assistant's prompt through an evaluation pipeline, a process that scores the prompt across a wide range of scenarios, and report the score in place of his impression. The team can then revise the prompt based on that data. A pipeline requires more work and cost upfront than a Friday skim, and it gives much more confidence that the prompt is reliable.